**Finding who created a project**

The creator of a project can be identified from the "Get project details" endpoint of the Claude Compliance API (`GET /v1/compliance/apps/projects/{project_id}`), which returns that person's tagged ID in `id` and email in `email_address`. Two situations produce null instead: the creator's account was deleted, or the creator has stopped being a member of an organization the key may read. Client code should allow for that null when it reads the enclosing field, `user`.